**We've connected HubSpot to the Small Business plugin. I'm assuming HubSpot is then the authority for scheduled posts, not the calendar file. Right?**

That is right for scheduled posts. In the social-content-engine skill of Anthropic's Small Business plugin, when HubSpot is connected its staged queue is the system of record, the authoritative copy, for anything already scheduled. The content calendar, kept as `content-calendar.md` in the working folder, covers everything still in draft. The split follows each post's state: a post that has been scheduled is governed by what the HubSpot queue says, and a post still being drafted is governed by the calendar. This division applies only if HubSpot is connected.